**Readiness checklist: self-hosted Claude Managed Agents on Kubernetes**

Work through these checks before installing the two Helm charts for self-hosted Claude Managed Agents.

1. **Do you have the archive?** The download is available only after your Anthropic account team grants access. Extract the release archive and stay in its top directory, because all commands are run from there.
2. **Is the cluster new enough?** The minimum is Kubernetes 1.30.
3. **Can the cluster host sandboxes?** It needs the Agent Sandbox controller, gVisor nodes, and a network plugin that enforces NetworkPolicy. On Google Kubernetes Engine (GKE), these are the Agent Sandbox add-on, a GKE Sandbox node pool, and either Dataplane V2 or Calico. Other clusters use the same install steps with different cluster prerequisites and a few different chart values.
4. **Is there a database?** You need PostgreSQL 16 or later, and the cluster must be able to reach it.
5. **Is there a registry?** The cluster has to pull from it. You build the three images yourself: `cma-server-image`, `cma-dispatcher` and `cma-sandbox`. Each is built for your nodes' architecture, such as `linux/amd64`, and tagged with the release's version, which follows the `v` in the archive's name.
6. **How will the server call models?** It uses a Claude API key, though a different inference provider is possible.
7. **Do you hold enough permissions?** Cluster-admin rights or the equivalent are required, since the install creates namespaces, Roles and a ClusterRoleBinding.
8. **Is your machine equipped?** Install `helm`, `kubectl`, `docker buildx`, `openssl` and the `ant` CLI.